A data engineer named Tomás deleted his old API key variable from his shell profile, signed in again, and still could not get Claude Code to use his company's Claude Enterprise organization. He assumed the key was the only thing to clean up.

During a migration from Claude Console to Claude Enterprise, several other values also override or bypass Claude Code's `/login` command, and Tomás should check for each:

```
CLAUDE_CODE_OAUTH_TOKEN
ANTHROPIC_BASE_URL
CLAUDE_CODE_USE_BEDROCK
CLAUDE_CODE_USE_VERTEX
CLAUDE_CODE_USE_FOUNDRY
```

The shell is not the only hiding place. Credentials can also sit in the `env` block of Claude Code's own settings files: `~/.claude/settings.json` for the user, and the `.claude/settings*.json` files inside repositories. Once both kinds of file are clean, he can run `/login` again and use `/status` to confirm the Enterprise organization appears.